The file `claude-code/README.md` in the GitHub repository anthropics/claude-code-playground states what entries in the "Claude Code setups" directory have in common. According to that README, every entry follows two things: the repository's template, `_template/README.md`, and its pre-flight checklist. The statement covers entries in all five subdirectories, namely `hooks/`, `claude-md/`, `settings/`, `workflows/` and `mods/`.